# Support thread: "My voicemail tool comes back as an error"

**Setup reported:** Claude Managed Agents (beta), a self-hosted sandbox, and a Python `EnvironmentWorker` that wraps an internal telephony MCP server. The server's tools are declared on the agent as custom tools, so the worker forwards each call and posts the answer as a `user.custom_tool_result`.

**Developer:** `get_voicemail` succeeds in the server logs, yet the session shows an error. Is the worker broken?

**Support:** What does the tool return?

**Developer:** An audio block.

**Support:** That explains it. Some MCP content has no equivalent in a tool result, and audio blocks and resource links are examples. Such content surfaces as an error. Ordinary failures arrive similarly: when the server reports a tool error, the worker posts an error tool result that the model can react to.

**Developer:** A different tool sometimes never answers at all. Where do I limit that?

**Support:** On the MCP client that your worker opens. In Python it is an argument of `ClientSession`:

```python
ClientSession(read, write, read_timeout_seconds=timedelta(seconds=60))
```

A hung call then turns into an error result, which fails sooner and is easier to read than a stall.

**Developer:** We could return the voicemail as transcribed text. Any concern?

**Support:** One. Whatever a wrapped tool returns enters the model's context, as do the tool's name and description, and all three count as untrusted input. A transcript holds words spoken by outside callers, and such text can influence what the agent does with its other tools, including `bash` on the worker host. The same reasoning is behind the rule to wrap only servers that you operate or trust.